**Q: My understanding is that a Salesforce Lead has fields showing whether it was converted and which records came out of it. Have I got that right?**

Yes. The Salesforce reference in the `salesforce-api` skill, published in Anthropic's `claude-tag-plugins` repository, lists four conversion fields among the common ones on the `Lead` sObject (record type): `IsConverted`, `ConvertedAccountId`, `ConvertedContactId` and `ConvertedOpportunityId`. Besides those, the common `Lead` fields are `FirstName`, `LastName`, `Email`, `Company`, `Status`, `LeadSource`, `Rating` and `OwnerId`. Selecting the conversion fields in SOQL, the Salesforce query language, works like any other field list:

```
SELECT Id, Company, IsConverted, ConvertedAccountId,
       ConvertedContactId, ConvertedOpportunityId
FROM Lead
```